**Questions a Manager Might Ask About the Darwinbox Plugin for Claude**

*What is the plugin for?*
It appears in the Claude marketplace and lets people work in the Darwinbox HR platform from Claude. The listing's summary reads: "Apply leave, track attendance, manage hiring and onboarding, file expenses and more in Darwinbox with your existing Darwinbox permissions." The work is done through Darwinbox's MCP server, which supplies Claude with named tools.

*What does it offer someone who leads a team?*
Darwinbox's listing says that managers can review three things: team attendance, goals and reportees, the people who report to them.

*Is there a tool for goals or for finding an employee?*
Yes. The listed tools include `darwinbox_add_edit_goals` for goals and `darwinbox_active_employee_search` for employee search.

*Which tools relate to expenses?*
Two of the listed names do: `darwinbox_add_expense_report_comment` and `darwinbox_add_unlinked_expenses_to_report`.

*Will every listed tool be available to me?*
Not necessarily. The set you receive depends on the modules and the tool visibility configuration that your organization has enabled for you. If a tool such as `darwinbox_add_edit_goals` is missing, those are the two conditions the listing names.

*What can the people on my team do for themselves?*
As employees, they can check their balances, apply for leave or work from home (WFH), regularize attendance, raise helpdesk tickets and pull payslips, according to the listing. The same dependence on enabled modules and tool visibility applies to them.